# Decision guide: when an MCP resource is the right choice

A Model Context Protocol (MCP) server can offer **resources**, which expose data to clients at addresses called URIs. Three questions help decide whether a feature belongs in a resource and which type to define.

## Does the feature fetch information or perform an action?

Resources play the role that GET request handlers play in an ordinary HTTP server. They are meant for retrieving information. A feature whose purpose is to perform an action falls outside what resources are for.

## Is the data read-only from the client's side?

These needs are a good match:

- autocomplete data, such as a list of documents
- file contents or database records
- configuration data
- any other read-only information that the client needs

## Should the client get the data on its own initiative?

The main advantage of a resource is that a client can fetch data proactively, with no reliance on tools or complex interactions. Document mentions illustrate this. When a user refers to a document, the client can read its content and inject it into the prompt automatically.

## Choosing the type

Once a resource fits, look at whether the client has to specify what it wants.

- Choose a **direct resource** when one static URI without parameters is enough. A full list of documents can live at `docs://documents`.
- Choose a **templated resource** when the URI needs parameters. A single document chosen by ID can live at `docs://documents/{doc_id}`.

An application that offers document autocomplete and then loads the selected document can define one of each.